`CLAUDE_CODE_MAX_CONTEXT_TOKENS` has a narrow scope in Claude Desktop on an LLM gateway. It alters the context window only when two conditions hold together: the session doesn't recognize the model ID, and the session would assume 200K tokens for it. A model that the session recognizes keeps its assumed window. So does a session started from the **1M context window** entry in the model picker, which assumes 1M tokens on any model ID.